**Retrieving tunnels from the Claude API**

A developer who wants to see which tunnels exist sends a GET request to `/v1/tunnels` on the Claude API and receives a list of tunnels in reply. That endpoint is named List Tunnels, and it belongs to the Tunnels API. Code that depends on it can be affected by changes that arrive with no deprecation period, because the whole Tunnels API is a research preview. The call also has to carry `anthropic-beta: mcp-tunnels-2026-06-22`.